# How to check a failing request to Zoom's token endpoint

These steps follow `oauth-errors.md`, the OAuth error reference in the Zoom plugin, a partner-built Claude plugin in the anthropics/knowledge-work-plugins repository. They apply when Zoom rejects an OAuth request, including one sent to the token endpoint:

```
https://zoom.us/oauth/token
```

1. **Confirm that nothing required is absent.** Error 4706 signals an omission. "Client ID or client secret is missing." means the app's credentials are absent from the header or the request parameter, so look in both places. "Missing grant type." means the header has no grant type, which OAuth requires.

2. **Send a supported grant type.** Error 4705, "Grant type is not supported from token endpoint.", clears when the request uses a valid one. The reference gives these examples:

```
authorization_code
refresh_token
account_credentials
client_credentials
urn:ietf:params:oauth:grant-type:device_code
```

3. **Recheck the credentials.** Errors 4702 and 4704 read "Invalid client." / "Invalid client secret." The possible causes are a client ID that doesn't match the authenticated client, a wrongly entered ID or secret, and an app that doesn't exist. Verify how both values are entered in the header. If they are correct, contact Zoom.

4. **Compare the redirect address.** Error 4709, "Redirect URI mismatch.", means `redirect_uri` is missing, null or incorrect. Make sure that it is entered correctly and matches the app configuration.

5. **Replace a stale or invalid authorization code.** Authorization codes last 5 minutes. Error 4733, "Code is expired", reports one that has passed that limit, and error 4734, "Invalid authorization code.", reports one that is invalid. Regenerate the code in either case.